Priya's operations team watches every company system from one monitoring dashboard, and what employees do with Claude in Excel and Outlook is missing from it.

Claude for M365 can forward that activity to an existing observability stack through a custom OpenTelemetry collector endpoint. Spans, the records that make up a trace, are exported there without the allowlist filter that applies to Anthropic's own collector. They carry the audit trail: session identifiers, surface, tool inputs and outputs, prompt content, and document references.

Because the filter is absent, Priya should treat the endpoint as holding prompt and document content when she scopes access controls and retention. One exception applies: a collector delivered by an administrator-managed settings document, such as the one Claude for Government delivers, receives only the content categories that the document selects.